The complete `agent.message` event in a Claude Managed Agents session carries an agent's finished message. From June 30, 2026, a client could see that text earlier, as it was generated, through two preview events named `event_start` and `event_delta`. Receiving them required opting in by adding the `event_deltas[]` query parameter to `GET /v1/sessions/{session_id}/events/stream`. The feature was called event deltas.